**Board meeting deck. Which skill in Presentations & Slides Design - Automations.app handles it?**

The skill is executive-board-update-deck. In the Claude marketplace listing for the Presentations & Slides Design - Automations.app plugin, its job is described as preparing concise presentations for executive and board reviews. The listing names three things these decks carry: decision-focused metrics, risks and follow-through. A leadership review where directors need the numbers that bear on a decision, plus the risks, fits that description. The executive-board-update-deck skill is one of the 23 presentation design skills that the listing says the plugin provides for PowerPoint, Google Slides and other decks.